A streamed `get_weather` call from `claude-opus-5` shows the event order of tool use in the Claude Messages API. The example response proceeds as follows:

1. `message_start`
2. A `text` block at index 0: `content_block_start`, a `ping`, `text_delta` events, `content_block_stop`
3. A `tool_use` block at index 1: `content_block_start`, `input_json_delta` events, `content_block_stop`
4. `message_delta` with `"stop_reason":"tool_use"`
5. `message_stop`

The `text_delta` events carry the sentence addressed to the user, and the `input_json_delta` events carry the tool's arguments as partial JSON strings.